Tobias runs the help desk at an engineering consultancy, and many tickets trace back to people launching months-old copies of Claude Code. He wants the old copies to stop running and to tell people what to do.

Claude Code's `requiredMinimumVersion` setting does that. It sets the oldest version the organization allows to start, and it works only in managed settings, the settings the organization deploys. When the running version is older, Claude Code exits at startup and tells the user to update through the organization's approved method.

```json
{
  "requiredMinimumVersion": "2.1.285"
}
```

Two limits matter for the rollout. The check runs at startup only, so an engineer in the middle of a session on an old version keeps working in that session. The setting also requires Claude Code v2.1.163 or later.